**Q: How do I get a human sign-off on the plan before a Claude Managed Agents workflow run begins?**

Ask for it in your instructions, because Claude Managed Agents (beta) has no approval step before a workflow run starts. The agent starts the run in the same turn that it writes the workflow, the program that runs many agents. To review a plan first, tell the agent to describe the run and wait for your approval, for example, "Describe the run you plan to start and wait until I approve it." If a run that you didn't approve starts anyway, ask the agent to stop it.